**Signature requires explicit instruction**

Whether a contract is ready to sign is the lawyer's decision, so nothing may go out for signature unless someone explicitly instructs it. What Claude may do is make an offer, under two conditions: the DocuSign MCP is connected, and every issue is either green or accepted. The offer covers generating the signature envelope and routing it to signers in the order the escalation matrix sets. These limits appear in the DocuSign integration of the `vendor-agreement-review` skill in Anthropic's claude-for-legal repository.